`zoom-meeting-sdk` is the skill that handles embedded meetings in the partner-built Zoom plugin for Claude, and `zoom-video-sdk` is the one that handles custom video experiences. The reference file "Interview Answer: Routing with zoom-general", in the anthropics/knowledge-work-plugins repository, lists both as targets that the `zoom-general` triage skill routes to:

```
Embedded meetings -> zoom-meeting-sdk
Custom video experiences -> zoom-video-sdk
```